"Upgrading from research preview" is the pre-migration checklist for MCP tunnels in Claude Enterprise. A tunnel created in claude.ai during the research preview keeps working, and the checklist comes before any migration step. It asks whether the organization has access to MCP tunnels, whether the install used a Tunnels API key, whether the organization's IP allowlist needs an entry for the install, and whether the tunnel has a Beta token. After those checks, follow the migration path that matches what the tunnel's page in **Organization settings > Tunnels** shows.